A meal-kit company needs delivery-box packing plans as clean JSON. Its prompt tells Claude Opus 5.5 to explain its steps first and print the data afterward, and a fragile regular expression then strips away the explanation.

The Claude API's `output_config.format` field works together with thinking and removes the need for that cleanup. With it set, the text block holds only the JSON. Thinking becomes the place where Claude works out the answer, so weighing box sizes against order contents happens there and stays out of the data.

Claude Opus 5.5 uses adaptive thinking by default, so the request needs only the format added. To inspect the reasoning during testing, the developer can override this model's `"omitted"` display default:

```json
{"thinking": {"type": "adaptive", "display": "summarized"}}
```